# How to run the first checks for a CI runner failure (oncall-kit example)

This procedure comes from the fictional runner-infra triage reference in Anthropic's anthropics/oncall-kit repository. Runners are the machines that execute CI jobs. Work through the four checks in order, and stop when the timeline explains the symptom. Placeholders such as `{{metrics}}` name a capability, not a vendor's tool.

**1. Scope by runner class.** Find out whether one class is affected or all of them. Trouble in a single class points at its image, instance type or pool config. Trouble everywhere points at the scheduler or the cloud provider.

```
(query: {{metrics}} → runner.queue_age by class, runner.available by class)
```

**2. Check for a provider stockout.** A stockout means the provider is out of a machine type. Capacity errors on one instance type, with the others fine, usually indicate this, and builds are then slow, not broken. The reference calls it an "overcast" fact to communicate, not a stormy one and not a bug to fix. Propose a fallback instance type only if policy names one.

```
(query: {{logs}} → provisioning errors, last 2h)
```

**3. Build the timeline.** List runner-image updates, pool-size changes and scheduler deploys that fall in the window.

```
(sources: {{deploys}}, {{code}} — runner-image and pool config paths)
```

**4. Read one dead job.** Open its full log, not the summary.

Before forming a theory about the cause, look in `lessons.md` for entries tagged `#runner-infra`, which is where the reference directs readers for known causes.